**A request queue that stopped loading**

The internal help desk tool at a brewery chain shows which add-ons and outside-service connections employees use with Claude, along with pending requests for new connections. On Monday the panel stopped loading. Nobody had deleted the key or changed the code, but an owner had switched off activity recording on Friday.

That switch is the cause. The tool reads plugins, connectors, and connector requests through the Admin API, using a key with the `read:compliance_org_data` scope. While the Compliance API is turned off, keys can't use that scope to read those resources.

To restore the panel, turn the Compliance API back on with the same **Compliance API** toggle used during setup. Keys can then read plugins, connectors, and connector requests again. Other data from the weekend fares worse: Activity Feed events that weren't recorded while the Compliance API was off can't be recovered.